Anthropic's JWKS endpoint for Claude Code serves the keys that verify session tokens from self-hosted environments (public beta on Team and Enterprise plans):

```text
https://api.anthropic.com/v1/code/.well-known/jwks.json
```

It is public and needs no authentication, and its response is a standard JSON Web Key Set (JWKS). The endpoint sets `Cache-Control: public, max-age=300`, which makes it safe to cache the key set and refetch it every five minutes.